# Comparing Zoom Scopes for Meetings, Webinars, Recordings and Reports

The Zoom plugin, a partner-built Claude plugin in the anthropics/knowledge-work-plugins repository, lists common Zoom OAuth scopes by resource in its scopes reference. A scope is a permission that an app requests during OAuth authorization. The names look alike across resources, but the descriptions differ.

| Resource | `read` scope | `write` scope | `master` scope |
|---|---|---|---|
| Meetings | `meeting:read`: view meeting details | `meeting:write`: create, update, delete meetings | `meeting:master`: full meeting access |
| Webinars | `webinar:read`: view webinar details | `webinar:write`: create, update webinars | `webinar:master`: full webinar access |
| Recordings | `recording:read`: view and download recordings | `recording:write`: delete recordings | `recording:master`: full recording access |
| Reports | `report:read`: view reports and analytics | none listed | `report:master`: full report access |

The write column varies most. The description of `meeting:write` includes deletion alongside creation and updates, while the description of `webinar:write` names only creating and updating. For recordings, the action attached to `recording:write` is deletion, and downloading falls under `recording:read`. Reports have just two scopes in the plugin's list.

Each of these scopes reaches the current user only, and each has an admin version for all users in the account. For meetings they are `meeting:read:admin`, `meeting:write:admin` and `meeting:master:admin`. Webinars have `webinar:read:admin`, `webinar:write:admin` and `webinar:master:admin`. The recording versions are `recording:read:admin`, `recording:write:admin` and `recording:master:admin`, and reports have `report:read:admin` and `report:master:admin`.